**Q: When the Medidata tool in Claude puts trial sites in order, what is it going on?**

Predictive Site Ranking, one of two tools in Medidata's MCP Connector for Claude, ranks clinical trial sites on three kinds of input, according to the connector's Claude marketplace listing: indication, past performance, and various study criteria. Indication refers to the disease or condition that the trial addresses. The listing names "various study criteria" as a group without itemizing them. The ranking serves a specific purpose, which is to help Medidata's Intelligent Trials customers predict, during protocol planning, which sites align with their enrollment goals.